Two site reliability engineers compare notes over lunch. Both have the same sign-in error from their scheduled issue report, but Arjun's appeared on the first run and Klara's after weeks of success.

Both use the Sentry triage quickstart in `anthropics/claude-quickstarts`, and its debugging table reads `mcp_authentication_failed_error` differently by timing. On a first run, the likely cause is that the organization rejects the user-bound MCP OAuth token through SSO enforcement or a similar policy. The org-issued token it would accept needs the `Sentry-Bearer` scheme, which the Managed Agents vault cannot send. Arjun is pointed to the README's "Known limitations".

After runs that used to work, refresh likely failed because the grant was revoked or the upstream session lapsed. `mcp-oauth-validate` shows the failing step. Klara archives the credential and re-runs setup:

```bash
ant beta:vaults:credentials archive --vault-id <vault-id> --credential-id <credential-id>
./agents/setup.sh
```